**An adapter layer for customers on two clouds**

A vendor of warehouse-training software sells to some customers on AWS and others on Google Cloud. Its developer is writing one adapter that continues long manuals after a pause and asks how much logic the two back ends can share.

For Resumable Messages (beta), where a resumption token continues a paused turn, Amazon Bedrock and Claude Models on Google Cloud (Google managed) match on two limits. Requests in batch jobs neither receive nor send tokens, and message threads are unavailable with or without the feature.

| | Amazon Bedrock | Google managed |
|---|---|---|
| Token scope | AWS account | Google Cloud project |
| Batch job type | Batch inference | Batch prediction |

The adapter should store the account or project beside each token. On Bedrock, AWS GovCloud is excluded, and `bedrock-runtime` requires InvokeModel, not Converse.